**Flashcards: Claude Platform data residency**

Data residency is the set of controls for where Claude inference runs (inference geo) and where data is stored (workspace geo).

**Front:** What is the feature's status, and where?
**Back:** Stable on the Claude API, on Claude Platform on AWS and on Claude Models on Google Cloud (Anthropic managed).

**Front:** Is it eligible for zero data retention (ZDR)?
**Back:** Yes, with restrictions that apply to Covered Models.

**Front:** Which models accept `inference_geo`?
**Back:** Claude 4.6 and later: claude-opus-4-6, claude-opus-4-7, claude-opus-4-8, claude-opus-5, claude-opus-5-5, claude-opus-5-6; claude-sonnet-4-6, claude-sonnet-5, claude-sonnet-5-5, claude-sonnet-5-6; claude-haiku-5-5; claude-fable-5, claude-fable-5-1, claude-fable-5-2; claude-mythos-preview, claude-mythos-5, claude-mythos-5-1, claude-mythos-5-2.

**Front:** What picks the inference region on Claude Models on Google Cloud (Google managed)?
**Back:** The endpoint URL or inference profile, as on Amazon Bedrock. Of the two Google Cloud offerings, only the Anthropic managed one accepts `inference_geo`.

**Front:** How can Claude in Microsoft Foundry keep inference in the United States?
**Back:** `inference_geo` is not applicable there. A deployment hosted on Azure can use the US Data Zone Standard deployment type.

**Front:** Where in the Claude Console are a workspace's inference geo restrictions edited?
**Back:** On the Data residency page, `platform.claude.com/data-controls/residency`, or in the **Data residency** section if **Data controls** opens. Pick the workspace beside the heading, set **Allowed** and **Default** under **Inference geo**, click **Save**, then **Confirm**.

**Front:** Those menus are disabled or missing. What next?
**Back:** Your role might not allow the change, so ask an organization admin to make it. On Claude Models on Google Cloud (Anthropic managed), both settings are read-only for every workspace.